**Questions and answers on writing a credible vulnerability report**

The answers below reflect Anthropic's article "Preparing your security program for AI-accelerated offense," which advises people who scan code and report their findings to its maintainers.

*What belongs in the first paragraph?*
It should give the bug and its impact in plain language. Anthropic's test is that a maintainer can grasp what is wrong and why it matters from that paragraph alone, without running anything.

*How does a reporter show that the finding is real?*
The reporter traces the code path: where the input comes in, where it is mishandled, and where the consequence appears. According to Anthropic, this walkthrough separates a real finding from a pattern match.

*Is a thorough explanation enough?*
Anthropic says a working reproduction carries more credibility than any amount of explanation. A runnable proof-of-concept qualifies, and so does a failing test case. It also recommends a proposed patch that the reporter would accept in the maintainer's place, since this demonstrates enough knowledge of the codebase to fix the problem within the project's conventions.

*How can a reporter tell whether they understand a bug that a model surfaced?*
Anthropic suggests closing the editor and explaining the bug from memory. Someone who cannot describe what goes wrong without consulting the model output does not understand it well enough to report it.

*What if the maintainer declines the report?*
The reporter should defer to that judgment and make peace with it. In Anthropic's view, the goodwill that comes from being easy to work with outweighs winning an argument about a single bug.